An online-course company starts a fresh container for every grading session, with `ant beta:worker run` as the entrypoint. After they attach saved rubrics and grading notes to their sessions, the agent finds nothing in the container.

Those notes are Claude Managed Agents memory stores, and in self-hosted environments the `ant` CLI worker does not mount them. Only the Python, TypeScript or Go SDK worker does. The host side needs no replacement: `ant beta:worker poll --on-work`, or the SDK poller, stays there. The per-session image is rebuilt around the SDK worker, with an entrypoint that constructs `EnvironmentWorker` and calls `handle_item()`. In TypeScript:

```typescript
const controller = new AbortController();
process.once("SIGTERM", () => controller.abort());
process.once("SIGINT", () => controller.abort());
await new EnvironmentWorker({ client, workdir: "/workspace", signal: controller.signal }).handleItem();
```

The signal wiring lets a stopped container still upload its changes. The image also needs a writable `/mnt/memory`.